**How to tell a TypeScript agent which tool categories it can search**

With tool search in the Claude Agent SDK, tool definitions are withheld from context and loaded on demand. A short system prompt section that lists the available categories of tools gives the agent context about what it can search for. These steps add one in TypeScript and handle a failed run.

1. Write a sentence that names the categories, such as Slack, GitHub and Jira.
2. Pass it in the `systemPrompt` option of `query()`. Select the `claude_code` preset and put the sentence in `append`, which adds your text to the preset's prompt instead of replacing it.
3. Wrap the loop in `try`/`catch`. A single-shot `query()` call yields an error result and then throws.
4. Read the result message's `subtype` inside the loop to learn why a run failed. One possible value is `error_during_execution`.

```typescript
import { query } from "@anthropic-ai/claude-agent-sdk";

try {
  for await (const message of query({
    prompt: "Find the Jira issue mentioned in Slack today",
    options: {
      mcpServers: {
        "enterprise-tools": {
          type: "http",
          url: "https://tools.example.com/mcp"
        }
      },
      allowedTools: ["mcp__enterprise-tools__*"],
      systemPrompt: {
        type: "preset",
        preset: "claude_code",
        append: "You can search for tools to interact with Slack, GitHub, and Jira."
      }
    }
  })) {
    if (message.type === "result") {
      if (message.subtype === "success") {
        console.log(message.result);
      } else {
        console.log(`Run failed: ${message.subtype}`);
      }
    }
  }
} catch (error) {
  console.log(`Session ended with an error: ${error}`);
}
```

Replace the URL with the address of your own MCP server before running the code. The `allowedTools` wildcard pre-approves every tool from that server. On a failed run, the loop prints the `subtype` first, and the `catch` block then receives the thrown error.